Amending a contract and applying a vendor credit are two actions that differ from creating or deleting a record, and each has a tool of its own: `amend_a_contract` for the contract change and `apply_vendor_credit` for the credit. Claude gets both, alongside a set of create and delete tools, from the marketplace plugin that connects it to a Rillet general ledger, listed in the Claude marketplace as Rillet.